**Decision guide: does the Code with Claude London murder mystery talk cover your question?**

One Code with Claude London talk is about building an AI-powered murder mystery game business with Claude. It is listed under the URL title "From idea to income: how I built an AI-powered murder mystery game business with Claude." The questions below match common interests to the topics that the talk's description lists.

*Are you interested in an agent applied to business administration?* According to the description, the talk covers automating cross-border VAT compliance, and the tool named for that job is a Claude Code agent. VAT stands for value-added tax, so this topic concerns meeting tax obligations that span countries.

*Do you want to hear about producing files meant for printing?* The description lists a generation pipeline, meaning a series of steps that creates an output, and that output is print-ready PDF kits.

*Is your question about fiction with many connected parts?* The talk is billed as a "zero to shipped" account of getting Claude to write narratives with multiple characters. The description sets two qualities for those stories: they are coherent, and their clues interlock, which is to say that the clues fit together.

| Interest | Topic in the session description |
|---|---|
| Tax | Cross-border VAT compliance automated with a Claude Code agent |
| Printable output | Generation pipeline for print-ready PDF kits |
| Story writing | Coherent multi-character narratives with interlocking clues, produced with Claude |

A yes to any of the three questions means the subject is among the talk's listed topics, each presented in the context of this one murder mystery game business.